A developer who displays only `text` blocks may conclude that Claude Fable 5.2 says nothing while it works through many tool calls. The model does write notes between calls about what it has discovered and what it will do next, but the response carries them in a different block type, and with `thinking.display` left at its default of `"omitted"` they contain no text. These are progress-update `thinking` blocks, and they explain why a long turn can look silent in such a client.